**`ZoomCCInterface.h`**

`ZoomCCInterface.h` is a header file of the Zoom Contact Center iOS SDK. The iOS reference map in the partner-built Zoom plugin, a Claude plugin for Zoom integrations in Anthropic's knowledge-work-plugins repository, states that the SDK headers are packaged in the iOS SDK zip and names this file as its example. The map counts those headers as one of its two primary references for the SDK. The other is the page at https://marketplacefront.zoom.us/sdk/contact/ios/index.html.

```
ZoomCCInterface.h
```